# Retrospective: tightening tool access on a general-purpose assistant

A team built an open-ended assistant on Claude Managed Agents (TypeScript SDK, `client.beta` namespace) and later reviewed how it handled tools. Two habits from the prototype were corrected.

## Habit 1: web tools enabled "just in case"

The prototype left `web_fetch` and `web_search` on because users might someday ask for them. The assistant's job description never mentioned the web, and for a general-purpose or open-ended agent both tools should remain disabled. The team rewrote the toolset entry in the agent's `tools` array:

```typescript
{
  type: "agent_toolset_20260401",
  default_config: { enabled: true, permission_policy: { type: "auto" } },
  configs: [
    { name: "web_fetch", enabled: false },
    { name: "web_search", enabled: false },
  ],
}
```

The entry has two parts. `default_config` turns the toolset on and sets the permission policy, while `configs` lists individual tools by `name` with their own `enabled` value. Users were told how to switch a web tool on: set its `enabled` to `true`, which is appropriate only when the described job requires the web.

## Habit 2: approving everything to keep runs moving

With `permission_policy: { type: "auto" }`, a tool call can pause and wait for approval. The application replies from the loop that streams the session's events. The prototype's loop replied `allow` to each paused call so that scheduled runs would not stall.

That shortcut was removed. The loop now follows this rule:

| Situation | Reply to a paused call |
|---|---|
| Nobody is watching the run | `deny` |
| Any run | never `allow` for every paused call |